Staff at a volunteer program send many recurring messages: they welcome newcomers, remind people about training, publish a monthly newsletter, check in, say thank you, invite volunteers to events and communicate in emergencies. In Claude Academy's use case "Create a volunteer management system", Claude drafts 12 email and message templates for these situations, ready to use and each paired with customization guidance and suggested sending schedules. This set is the Communication Templates deliverable.